**If only the storage for Transcripts and Safety Cases fails, does traffic to Claude stop?**

On Claude Platform and Claude Platform on AWS, no. A failure of that storage alone doesn't block requests under Enterprise Frontier Safeguards (beta). What you lose is delivery: for as long as Anthropic can't write to that customer-owned storage, you don't receive Transcripts (readable copies of prompts and responses) or Safety Cases there. Safety Correspondence, meaning Safety Cases, Safety Notices, and your Safety Case Responses, behaves the same way as Transcripts.

Note the word "alone". Failed writes of Sealed Safety Data, the encrypted category, are different: Anthropic might refuse requests after a grace period of up to 24 hours.